**Questions about Claude Code files that live outside the usual directories**

*I changed a value in my settings and passed it with `--settings`, and neither took effect. What outranks them?*
Look for `managed-settings.json`. It carries enterprise-enforced settings, and neither your own settings files nor `--settings` values can override them, apart from narrow exceptions. The file is system-level, and the path differs by operating system.

*My repository has an `AGENTS.md` and no `CLAUDE.md`. Can Claude Code use it?*
Yes. `AGENTS.md` contains project instructions written for AI coding agents, and Claude Code can load it in place of a `CLAUDE.md`. The project root, `.claude/`, and any other directory are all valid locations.

*Does every installed plugin get copied into `~/.claude/plugins`?*
No. Two kinds of install leave the files elsewhere, as the next answers describe.

*What happens with a marketplace `command` source in link mode?*
The plugin's files remain in the directory that the command prints, and Claude Code keeps only links to them in `~/.claude/plugins`. You need Claude Code v2.1.229 or later to use a `command` source.

*I added a marketplace from a local path. Which copy of its plugins does Claude Code load?*
If the marketplace lists the plugin by relative path, Claude Code loads it in place, straight from the source directory, and doesn't use a cache copy.